Showing Claude's name and logo on a Claude Platform OAuth button is subject to terms, and which terms depends on the button. For the Linked billing button, the rules are in the Linked Billing Beta Terms (anthropic.com/legal/linked-billing-terms). For a sign-in button, such as one labeled "Log in with Claude", they are in the Linked Identity Terms (anthropic.com/legal/linked-identity-terms). The OAuth service itself is in beta.